**Q: I thought the Claude plugin directory was only for paid subscribers. I'm on Free. Can I look through it?**

You can, in chat. The plugins page at claude.ai/customize/plugins lets you browse the directory in chat on the Free, Pro, Max, Ultra, Team, and Enterprise plans. The paid-plan condition applies to Cowork, where browsing the directory is available on paid plans.

Members of a Team or Enterprise organization may not see the directory, because an Owner can remove it as a plugin source for the organization.

Claude Code has its own route in v2.1.287 and later. Type this in a session:

```
/plugin directory
```